**Tool runner method names in each Claude SDK language**

The tool runner executes the tool-use loop for a Claude API application: it calls the API, runs the requested tools and feeds the results back until the loop completes. The method sits under the beta messages namespace in each language listed here, with spelling that varies by language. Go's version is the one that carries a `New` prefix.

| Language | Call |
|---|---|
| Python | `client.beta.messages.tool_runner()` |
| TypeScript | `client.beta.messages.toolRunner()` |
| Java | `client.beta().messages().toolRunner()` |
| PHP | `$client->beta->messages->toolRunner()` |
| C# | `client.Beta.Messages.ToolRunner()` |
| Go | `client.Beta.Messages.NewToolRunner()` |